**New to this. When I delete a user profile through the Claude API, do I get an empty response, or is there something to parse?**

There is a body to parse. The Delete User Profile endpoint, `DELETE /v1/user_profiles/{user_profile_id}`, returns a `DeletedUserProfile` object, and it has three fields. `type` identifies the kind of object and is always `"user_profile_deleted"`. `user_profile_id` is a string holding the `uprof_`-prefixed ID of the profile that was deleted. `id` is also a string with that same ID, but it is deprecated, so read `user_profile_id` in new code.